To settle what should be built, and which constraints it has to meet, before any code gets written, several Claude models can work in coordination on the requirements and bring assumptions into the open. The result of that work is a structured execution plan. This is how the planning system at CodeRabbit operates, according to the account Anthropic published on May 27, 2026; the AI code review company inserted it ahead of code generation.